Archiving and deleting are reported separately on a Claude Managed Agents (beta) session. Delete the session, and any active event stream ends with no more events to come; the event for this is `session.deleted`. Archive it instead, and the event is `session.status_terminated`, the same one that an unrecoverable error produces.